**I'm drawing up an error taxonomy for our Claude API client. How many ways can a request be turned down, and which ones involve fallback?**

Four:

1. A safety classifier refuses. The status is 200 and `stop_reason` is `"refusal"`.
2. Claude says no in its own words. The status is 200 and the reply is ordinary text.
3. Input validation or copyright validation rejects the request with a 400 error.
4. A rate limit, overload, or server error returns a 429, 529, or 500 error.

Fallback, meaning a retry on another model, is triggered by the first kind alone. The other three never start it. Even the first has a carve-out: server-side fallback won't retry a classifier refusal whose category is one of the excluded categories, so your client still needs a path for refusals that reach it.